The ordinary-observer test is the infringement test for design patents, and the infringement-triage skill in Anthropic's ip-legal plugin (claude-for-legal repository) describes it as a *comparison* test. The imagined observer is "familiar with the prior art," meaning earlier designs. As a result, the scope of the patented design narrows as the prior-art field becomes more crowded. In its design patent output, the skill directs Claude to flag which prior art is known and which is missing.